Imagine that a faulty agent prints its credential somewhere that others can read it. How far the billing damage spreads depends on what the agent was holding. With a per-customer OAuth access token from Claude Platform Linked billing (beta), only the customer who owns the token can be billed. The exposure is limited but real, since whoever picks up the token can keep charging that customer until it expires, up to 1 hour after it was issued.